While cleaning up firewall rules for a podcast editing service, an engineer finds one entry for `160.79.104.0/23` and another for `160.79.104.0/21`, both labeled Anthropic. The smaller range sits inside the larger one, so she suspects a typo and considers deleting it as a duplicate.

Both entries should stay. The overlap is intended, and the ranges serve opposite directions. `160.79.104.0/23` is one of Anthropic's inbound ranges, which your network connects to when it reaches the Claude API, Claude Console, or claude.ai. `160.79.104.0/21` is one of its outbound ranges, from which Anthropic sends requests to your systems, such as tool calls to an MCP server.

A firewall rule for one direction doesn't cover the other. The `/23` entry permits the service's outgoing API calls, and the `/21` entry permits incoming requests from Anthropic.